**Q: I'm following the self-hosted Claude Managed Agents quickstart against a Kubernetes install. Do I keep `compose-sandbox`, and where does my session actually run?**

Replace `compose-sandbox` with `default` when you start the session. On a new install, `default` is the environment that the Helm charts create. Each session gets its own sandbox pod, where a worker runs the agent's shell and file tools. Ask the agent to run `hostname`, then look for a pod with that name:

```bash
kubectl -n cma get pods
```

It appears beside the pod of the dispatcher, the component that polls the server for work. By default, a sandbox pod goes away about 5 minutes after the agent's turn ends. If the pod is missing from the list, have the agent run `hostname` again.